Sweater patterns from a knitting app sometimes end abruptly at row 40, and at other times the saved instructions are simply unreadable to the parser. The developer treats both as one random glitch.

On the Claude API, streamed tool input can become unusable in two ways. With fine-grained tool streaming (`eager_input_streaming` set to `true`), the server does not validate fragments, so they can add up to invalid JSON. Separately, a response can reach `max_tokens` partway through a parameter.

The stop reason exposes the second cause. When it reads `max_tokens`, the app chooses between retrying the request with a higher `max_tokens` and repairing the partial input. For the first cause, a guarded parse catches the bad string, which goes back to Claude in a `tool_result` with `is_error` set to `true`. A strict tool call whose block stays open is omitted from the next request instead.